Marcus, an electrician, said he wanted pages only and no downloads. Later a Word file turned up for a document going out for signature, and he asked whether his choice had been ignored.

It had not. The document format file in Anthropic's Small Business plugin contains an override rule, which it calls its whole point: "preference decides the courtesy copy; a genuine external requirement is never optional."

A courtesy copy is a file that exists purely as a convenience format. A stated preference for HTML removes those. It never removes a file that the mechanism itself requires. E-signature routing through DocuSign needs an actual document to attach, so that file is made even under an HTML-only preference. Marcus's setting still applies wherever a DOCX would have been only a courtesy, and there he gets the HTML page.